**Is the app ready to link customers?**

Before linking anyone through Claude Platform's Linked billing beta, verify that your app can authenticate and has the right scopes. For identity, look for four items: the identity provider, the **Expected audience**, the operator service account, and the default workspace, all on **Client authentication**. For scopes, look on **Permissions** for `billing:attribution` enabled under **Billing**, plus **Offline access** when you want refresh tokens. Both tabs belong to the OAuth app's page in the Claude Console, which should carry no warning about being unable to authenticate.